The cache read price for Claude Opus 4.8 is $0.50 per million tokens, or 10% of the model's $5 base input price. Prompt caching does not apply that percentage to every model. Claude Opus 5.6, Claude Opus 5.5, Claude Sonnet 5.6 and Claude Sonnet 5.5 bill cache reads at 5% of base input. Claude Fable 5.2, Claude Mythos 5.2, Claude Fable 5.1 and Claude Mythos 5.1 bill them at 2.5%.